Twenty tool calls with a reminder after each one leave twenty reminder messages in a Claude API transcript, and all of them should stay there. Removing old ones would edit the history and cause cache misses, while cleared ones cost no input tokens. Each round appends one more after the `tool_result` message:

```json
{"role": "system", "content": "Log progress before the next call.", "clear_at": "next_user_message"}
```

Skip this every-round cadence on Claude Sonnet 5.5, which can ignore such reminders. The mechanism is the turn-scoped system message, set with `clear_at` under the beta `mid-conversation-system-clear-at-2026-08-21`.